**Controller availability in the Zoom Windows Meeting SDK**

`MEETING_STATUS_INMEETING` is the meeting status that marks when meeting controllers become usable, according to the Windows Meeting SDK authentication-pattern guide in the partner-built Zoom plugin of Anthropic's knowledge-work-plugins repository. Controllers are the objects that an app fetches from the meeting service to handle audio, video and chat. The guide lists three phases. Before `MEETING_STATUS_INMEETING`, the getter calls return `nullptr`. After it, the controllers are safe to use. After `MEETING_STATUS_ENDED`, the controller pointers are invalid.

```cpp
IMeetingAudioController* audioCtrl = g_meetingService->GetMeetingAudioController();
IMeetingVideoController* videoCtrl = g_meetingService->GetMeetingVideoController();
IMeetingChatController* chatCtrl = g_meetingService->GetMeetingChatController();
```